**Worked Example: A JWT Migration That Ends in a Scope Error**

A developer working with Claude and the partner-built Zoom plugin (from Anthropic's knowledge-work-plugins repository) has an integration built on the Zoom Marketplace JWT app type. The developer asks two things that the plugin's rest-api skill lists among common forum questions: how to switch from the JWT app type to Server-to-Server OAuth, and what `grant_type=account_credentials` and `account_id` are.

The skill gives Claude a two-part answer pattern for this. Claude first explains that the Marketplace JWT app type is deprecated for the Zoom REST API. It then shows the token request, and shows where to store and refresh tokens on the server side.

Suppose the developer completes the switch, and a call now fails with "does not contain scopes". The skill's checklist says to ask first for the exact error, which means the HTTP status plus Zoom's error `code` and `message`. It also says to ask which scopes are currently on the token and whether they match the endpoint in question.

With that information, Claude works through the causes the skill lists for "does not contain scopes" and for the related error "Invalid access token". The scopes may never have been granted, or may not have been activated. The token may belong to a different account or app than the developer intended. The OAuth app type may not suit the use case. Finally, the code may use `me` incorrectly, because User OAuth and Server-to-Server OAuth follow different rules for it.